A wedding-planning startup is building an agent that contacts vendors, checks dates and assembles schedules. One founder wants the most powerful model from day one, the other wants the cheapest, and neither has any test results.

For most agent workloads on Claude Platform, the starting point is the newest Claude Opus model at its default effort, the setting that trades cost for intelligence. Run it on the startup's own planning tasks and record the score and the cost per completed task. If quality falls short, raise the effort and run the evals again. Claude Fable 5.2 is the choice for demanding reasoning and long-horizon agentic work, or when the newest Opus at higher effort still misses the bar. Fable 5.2 has data retention requirements, so the founders need to check those before trying it.